The harness, in Anthropic's May 14, 2026 article "How Claude Code works in large codebases," is the ecosystem built around the model. Anthropic argues that in practice the harness determines how Claude Code performs more than the model alone does. The article counts the opposite belief, that Claude Code's capabilities are solely defined by the model used, among the most common misconceptions, and observes that teams tend to fixate on a model's benchmarks and its results on test tasks.